**The Verification Portal and AWS account links for Bedrock**

The Verification Portal is where you link an AWS account for user profiles on Amazon Bedrock when the account needs neither Enterprise Frontier Safeguards nor zero data retention (ZDR). After linking, let your Anthropic account team know which accounts you linked. An account that should have Enterprise Frontier Safeguards or ZDR takes a different route: its link must always be started from AWS, and your account team can tell you how.